More than one model behind a single version of a hillclimb eval is flagged in `report.html` by a chip reading "mixed". The trigger is the number of distinct `row.model` values for that version: the chip appears once the count exceeds one. Those values are kept in the optional `model` field, a string or an array of strings, on the version's `Variant` object in the hillclimb/v2 `state.json`.